A freelance journalist halted a long research run by accident and wants to know whether the findings are gone. Nothing from that run ever appeared in his chat window, even after he sent another message.

In the Chat SDK × Claude Managed Agents quickstart from anthropics/claude-quickstarts, those replies survive. After Stop is pressed, the turn continues on the server, and the bridge (the server code between the chat and the Managed Agents session) discards the abandoned turn's replies instead of posting them into the new request. That explains their absence on screen. The session's event log, the durable record from which transcripts are replayed, still keeps them.

To see them, he waits until the turn finishes and picks the chat again from the sidebar. The replay shows everything, including the replies that went nowhere.